# Code review: mirroring session settings from Managed Agents events

The Python function under review keeps a local copy of a Claude Managed Agents session (beta, Claude API). It processes events as parsed JSON.

```python
def apply(state, event):
    if event["type"] == "session.updated":
        state["title"] = event.get("title")
        state["budget"] = event.get("budget")
        state["metadata"] = event.get("metadata", {})
        state["agent"].update(event.get("agent") or {})
    elif event["type"] == "system.message":
        state["system_turns"].append(event["content"][0]["text"])
```

**Absent fields get overwritten.** `session.updated` fires when an UpdateSession request changed one or more fields, and it includes only what changed among `agent`, `budget`, `metadata` and `title`. A title-only update would wipe the local budget here.

**Null and missing are merged.** `budget` appears only if the budget changed. It holds the new budget after a set or replace, and it is null after a removal. Test for the key.

**The agent is merged as a diff.** `agent` shows up only when tools or mcp_servers changed, and it is then the full materialised snapshot. Replace the stored value.

**Metadata is ambiguous.** When present, it is the complete bag following an update that set non-empty metadata. It is missing both when metadata was untouched and when it was cleared to empty, so absence proves neither.

**System text is truncated.** A `system.message` event carries mid-conversation content appended as a `role: "system"` turn. Its `content` is an array of text-only blocks, so read every block.

```python
def apply(state, event):
    if event["type"] == "session.updated":
        for key in ("agent", "budget", "metadata", "title"):
            if key in event:
                state[key] = event[key]
    elif event["type"] == "system.message":
        state["system_turns"].append([b["text"] for b in event["content"]])
```

Any display built on this state should note that the new configuration takes effect from the next turn.